**Does the built-in search stop at finding pages?**

*Been building integrations for years, new to the Claude API. My expectation is that its search feature does the lookup and that attribution is a second feature I enable somewhere else. Correct?*

Not quite. The web search tool on Claude Platform covers both halves: it searches the web, and it cites the results. Citing is part of what this one tool does. In the `tools` list of a Messages request, the basic version looks like this:

```json
{"type": "web_search_20250305", "name": "web_search", "max_uses": 10}
```

Because it's a server tool, the API runs the search for you. On a long-running turn, the API might pause and return the `pause_turn` stop reason. Continue by sending the paused content back as an assistant message.